**Lifecycles in Claude Managed Agents**

Anything a developer creates in Claude Managed Agents has a life of its own, and the operations on offer differ from one resource to the next. The architecture rests on four pieces: agents, sessions, environments and vaults. The shortest path to a working result touches three of them, in a fixed order: agent first, environment second, session third, and finally the stream.

*Agents* are versioned. Their lifecycle has four operations: create, update, list versions and archive.

*Sessions* are described by status. A session passes through status transitions, and idle and terminated are two of the states it can reach, each with its own meaning. Resuming a session is governed by rules of its own.

*Environments* carry cloud and networking configuration, are administered through management endpoints, and follow a reuse model. The cloud containers that Managed Agents offers have a runtime, an image configuration, and settings for network and storage.

*Vaults* are where credentials are kept. A vault is created, credentials are added to it and later rotated, OAuth refresh is supported, and the vault can be archived. Archiving therefore appears in two lifecycles, the agent's and the vault's.

Two further capabilities sit beside the four pieces. *Memory* is a resource with its own shape, scoping and lifecycle, so it deserves separate planning. *Skills* have a packaging model and a loading model. Teams whose code predates general availability (GA) also have migration paths from earlier APIs and preview shapes to GA managed agents.